**Q: I grepped `word/document.xml` once at the start and saved the line numbers for all my edits. Those stay valid across the redlining scripts in the resume-generator demo's docx skill, don't they?**

They don't, because line numbers change after each script run. The docx skill in the resume-generator demo of anthropics/claude-agent-sdk-demos tells Claude to always grep `word/document.xml`, the main contents of an unpacked .docx file, immediately before writing each editing script. That grep gives the current line numbers and verifies the text content. Since the skill's tracked changes workflow runs one script per batch of 3-10 changes, the grep is repeated before every batch's script.